# Set and Delete Compared: Claude Code Managed Settings for RBAC Groups

Of the four operations (list, get, set and delete) in the RBAC Groups resource for Claude Code managed settings, two change data. The resource belongs to the beta Claude API for organizations and lives under `/v1/organizations/claude_code/managed_settings/rbac_groups`. Both changing operations act on a single RBAC Group, which is identified by `{rbac_group_id}` in the path.

| | Set | Delete |
|---|---|---|
| Full name | Set RBAC Group Claude Code Managed Settings | Delete RBAC Group Claude Code Managed Settings |
| HTTP method | POST | DELETE |
| Effect on the group's settings | Creates or replaces them | Deletes them |

Written out in full, the two requests differ only in their method:

```
POST /v1/organizations/claude_code/managed_settings/rbac_groups/{rbac_group_id}
DELETE /v1/organizations/claude_code/managed_settings/rbac_groups/{rbac_group_id}
```

Set is the choice when a group should end up with Claude Code managed settings. It serves a group receiving settings for the first time as well as a group whose existing settings are being replaced.

Delete is the choice when a group's Claude Code managed settings should be gone. The call reaches beyond the settings themselves, since the group is removed from `rbac_group_order` as part of the same operation.

Alongside its endpoints, the beta RBAC Groups resource names two types. One is the object `BetaClaudeCodeRBACGroupManagedSettingsSummary`. The other, `BetaClaudeCodeRBACGroupStatus`, is a union whose value is either `BetaClaudeCodeRBACGroupStatusActive`, `BetaClaudeCodeRBACGroupStatusDeleted` or `BetaClaudeCodeRBACGroupStatusUnknown`.